Claude for Manufacturing is a plugin kept in Anthropic's GitHub repository anthropics/claude-plugins-official. It provides skills for the work a plant runs on, including quoting make-to-order jobs, writing nonconformances and 8Ds, diagnosing breakdowns and reporting the morning numbers. Its README gives its maintenance status as a reference implementation: the project is not actively maintained or monitored, does not accept contributions, and is provided AS IS, without warranty.